**`Tunnels.Certificates.Get` and `Tunnels.Certificates.Archive` in the Anthropic Go SDK**

`client.Beta.Tunnels.Certificates.Get` calls GET /v1/tunnels/{tunnel_id}/certificates/{certificate_id}, and `client.Beta.Tunnels.Certificates.Archive` calls POST /v1/tunnels/{tunnel_id}/certificates/{certificate_id}/archive. Both beta methods return `*anthropic.BetaTunnelCertificate` and an error. Their positional string argument is the certificate ID, not the tunnel ID. This differs from `Certificates.New` and `Certificates.List`, which take `tunnelID` in that position.

```go
var getParams anthropic.BetaTunnelCertificateGetParams
cert, err := client.Beta.Tunnels.Certificates.Get(ctx, certificateID, getParams)

var archiveParams anthropic.BetaTunnelCertificateArchiveParams
cert, err = client.Beta.Tunnels.Certificates.Archive(ctx, certificateID, archiveParams)
```